**Archive-then-stop order for a compromised MCP tunnel**

The archive-then-stop order sets the sequence of two actions in a Claude Enterprise MCP tunnel compromise. An Owner archives the tunnel first. The engineer then stops the tunnel stack, meaning the tunnel's install in each cluster or host, as soon as the archive is done and never ahead of it. Reversing the order is risky: with the legitimate stack down and the tunnel not yet archived, an attacker's tunnel client could be the only one still connected.